**The MCP Security Interest Group lists five discussion topics and mine isn't one of them. Does that mean they won't talk about it?**

It does not. Those items form the current discussion agenda of the Model Context Protocol (MCP) Security Interest Group, and the list is explicitly not exhaustive. It will evolve as the group identifies new areas of interest. The five entries are SDK vulnerability disclosure, runtime drift, supply-chain integrity, tool identity across servers, and capability declarations. A topic outside them can still be raised: anyone may add to the call for agenda that the facilitators post in `#security-ig` on Discord before each monthly call. The group's scope still applies, so OAuth flows, for example, belong to the Authorization Interest Group.